With `code_execution_20260521`, supported from June 11, 2026, the Claude API's code execution tool stated its time limit inside its own tool description. The limit was 90 seconds of execution time for each cell. Disclosing it there let Claude budget long-running cells against the time available. The version needed no beta header, and it is selected through the tool's `type`:

```
type: "code_execution_20260521"
```